Omar spends Friday afternoons copying order numbers into an old desktop program by hand, and he wishes something could do the clicking for him. Computer use in Claude Cowork is the matching feature: Claude clicks, types, and moves around the screen directly. Several conditions apply. It runs on macOS and Windows but not on Linux, and Claude Desktop must be open. Pro, Max, and Ultra plans include it. On Team and Enterprise plans it is in beta and starts working only after an owner turns it on, and some of those organizations don't have it at all. Omar's company is on a Team plan with Windows PCs, so he should ask an owner whether computer use is available and can be enabled.